`managed-agents-2026-04-01` is the beta header for Claude Managed Agents. It applies to the feature as a whole, cloud environments included, which are the sandbox configurations where agents run. The beta is offered on the Claude API, on Claude Platform on AWS, and on Claude Models on Google Cloud (Anthropic managed). All three platforms list the feature with beta status.